# Questions and answers: when to expand a Claude program dashboard

**We made our first program dashboard with Claude. Should we add the rest of our programs now?**

Wait until maintaining the first one is easy. The next stage after creating a dashboard is learning to update it regularly and folding those updates into the organization's quarterly routine. The signal to grow is that this cycle feels effortless.

**What does expansion look like once we get there?**

It can go in three directions: covering additional programs, taking on more sophisticated analysis, or producing audience-specific reports, meaning versions shaped for one stakeholder group. A follow-up prompt might ask Claude for an extra sheet showing how satisfaction and completion rates vary by participant age group and zip code, or for a deep-dive PowerPoint on a single program.

**Why hold back when Claude can build many charts?**

The risk is that the whole effort gets dropped. When an organization attempts to visualize all of its data at the same time, the workload can become overwhelming, and such organizations often abandon the project.

**What are we building toward?**

A fuller result is a visualization suite, a set of Claude-made files such as an Excel dashboard and a PowerPoint presentation that surface the impact stories in program data. Board members can take in its formats at a glance. Donors are inspired by them. Funders see them as evidence of the organization's capacity.

**Is there a setting to check?**

Code execution and file creation must be enabled in settings for Claude to create working Excel dashboards with formulas, charts, conditional formatting and interactive elements.